# The Glean API behind the enterprise-search plugin

Anthropic's GitHub repository anthropics/claude-tag-plugins holds plugins that connect the @claude agent to common SaaS services. One of them, enterprise-search, lets @claude search across all connected sources, read documents and submit relevance feedback. Its skill, also called enterprise-search, does this through three endpoints of the Glean Client REST API:

- `/rest/api/v1/search`
- `/rest/api/v1/getdocuments`
- `/rest/api/v1/feedback`

Glean's full Client API is larger and also covers chat, collections, people and autocomplete. Glean-compatible backends, meaning other servers that accept the same calls, may not implement those extra endpoints.

## One request convention

According to the skill's API reference, all requests share one form. Each is a `POST` with a JSON body, addressed to `${GLEAN_BASE_URL}/rest/api/v1/...` and carrying two headers:

```
Authorization: Bearer ${GLEAN_API_TOKEN}
Content-Type: application/json
```

## What a search request can contain

`POST /rest/api/v1/search` retrieves ranked results from the index for a query and optional filters. Its body has seven fields. The search terms go in `query`, which is required for meaningful results. `pageSize` states how many results are wanted, though servers may return fewer. `cursor` carries a pagination token from an earlier response, and `requestOptions` is an object for filters and hints.

The other three fields tune how the server handles the call. `timeoutMillis` sets a server-side timeout, and exceeding it produces a `408`. `maxSnippetSize` is a hint for the length, in characters, of the text previews that come back with results. The boolean `disableSpellcheck` tells the server not to auto-correct the query.